A city government's developer built a project picker that hides any row without a title, on the assumption that untitled means deleted. Employees then complained that live projects were missing from the usage list.

The rows come from `/v1/organizations/analytics/projects`, the Claude Enterprise Analytics API endpoint for the new projects experience. There, `project_name` is `null` in three cases: a private project, a deleted project, or a project with no name. Deletion is signaled by `project_status`, which is `active` or `archived` and is `null` for a deleted project. In JavaScript, the picker can separate the cases:

```javascript
const deleted = row.project_status === null;
const label = row.project_name ?? row.project_id;
```

Filtering on `deleted` keeps private and unnamed projects visible, and the ID serves as a fallback label where the name is missing.